**`sound.cues.done.layers[0].gain is a number, 0 to 1`**

An error of this form comes from `$.theme.set` when a Claude Code mod passes a `sound` value outside its allowed range. The message names the field to correct. The call fails and sets nothing, so a mod with the `catch` block below logs the error to the transcript and loads its theme without sound, leaving no speaker button in the Claude Desktop app. Theme sound needs v2.1.329 or later in the Code tab. Here `look` is the rest of the theme.

```javascript
try {
  await $.theme.set({ ...look, sound })
} catch (error) {
  $.ui.log(error.message)
  await $.theme.set(look)
}
```